Claude's knowledge of the world comes from two places: training, which baked information into the model, and the current context. A user who wants to trace the origin of Claude's answers, find where tokens (the unit that measures Claude usage) may be running higher than expected, or weigh cost against quality deliberately will find those topics on Claude Academy. They are taught in "How context affects Claude's performance and cost", part of the AI Fluency collection.